**Q: Resume isn't working on my nf-core Nextflow run. If I wipe `work/` and start again, the cached results are still kept, aren't they?**

No, a forced clean restart loses the cache. That warning comes from the troubleshooting reference of the nextflow-development skill, in the bio-research plugin of Anthropic's knowledge-work-plugins repository. When resume is not working, the first thing it shows is a check that the work directory exists:

```bash
ls -la work/
```

It then shows how to force a clean restart, marked "loses cache". The commands delete the `work/` directory and the `.nextflow*` files and run the pipeline again:

```bash
rm -rf work/ .nextflow*
nextflow run nf-core/<pipeline> ...
```

In the last line, `<pipeline>` stands for the pipeline's name.